Nightly, an online course platform wants to hand Claude thousands of student essays in one bulk job. Its developer also hopes to fill a model dropdown from an API call and pull spending figures into an internal report. The calls go to Amazon Bedrock's `bedrock-runtime` endpoint, which exposes the `InvokeModel` and `Converse` APIs.

The Messages API is supported there, so the essays can be sent to Claude as ordinary Messages API requests. The other plans rest on endpoints that are missing. `bedrock-runtime` does not support the Message Batches API for the bulk job, the Models API for the dropdown, or the Usage and Cost API for the report. The Admin API and the Compliance API are unsupported as well. The essay pipeline should be designed around the Messages API, with no dependency on those five endpoints.